A game studio runs its build agent's tool calls on its own Google Cloud machine, using the same account credentials as the worker process because that was quickest to set up. Publishing a build requires a producer's confirmation, so the team considers releases safe.

That setup undermines the approval in a Claude Managed Agents session with async tools, which are turned on at creation with `async_tools={"type": "enabled"}`. The agent's scripts make tool calls, and a self-hosted worker's AWS or Google Cloud credentials let a script confirm its own call. The studio should run tool calls where they can't reach those credentials or the cloud metadata server.

The same risk comes from Anthropic credentials. With a Developer API key or a Claude API access token, a script can confirm its own call, so the agent must not be given either one.